Setup of Claude's centralized management begins at admin.claude.com. An eligible admin from any organization under the parent organization, which represents the company across Claude Enterprise and Claude Platform, goes there and proposes the parent organization admins. Eligible admins of any remaining organizations then approve. When the beta launched on November 5, 2026, Anthropic noted that not every parent organization or organization was eligible yet and advised checking the setup guide before starting.